**Q: I've always thought that changing our roadmap often shows we're responsive to the market. Does the roadmap-update skill in Anthropic's product-management plugin back me up?**

Not really. The skill warns that "frequent changes may signal unclear strategy, not good responsiveness." It says "may," so it does not claim that every frequently revised roadmap reflects a weak strategy, but it cautions against reading a high rate of change as a good sign by default. Its recommendation is to track how often the roadmap changes. This advice belongs to the skill's guidance on avoiding roadmap whiplash, and a running count of your revisions gives you something concrete to check when deciding whether the strategy behind the roadmap is clear.